Some checks on a JWT's claims are beyond what a federation rule's structural matcher fields can express, and for those a rule carries an expression written in CEL. Three limits govern it: the result has to be a boolean, `claims` is the sole variable it can refer to, and anything constant-true (for instance `true`) gets a 400 rejection. The Anthropic Terraform provider's `anthropic_federation_rules` data source shows this expression as `condition` under `match`.